Sizing a trial whose primary outcome is measured on a continuous scale rests on two inputs: the mean difference expected between groups, supported by 2-3 similar trials, and a common standard deviation. With a two-sample t-test or an ANCOVA that adjusts for baseline as the test, alpha is typically 0.05 two-sided, power typically 80%, and allocation 1:1 unless a different ratio is given. Anthropic's clinical-trial-protocol skill, in the anthropics/healthcare repository, lays out its sample size section for continuous endpoints in this way.